Giving an agent access to a memory store on Claude Managed Agents on Amazon Bedrock takes one addition to the agent's definition in the beta Anthropic Terraform provider. That same definition identifies its model by inference profile ID, for instance `us.anthropic.claude-sonnet-5-5`. The addition for memory goes among the agent's `tools`, and without it the agent cannot use the store:

```hcl
{ memory_toolset_20261030 = {} }
```

The key of that entry is the tool type, `memory_toolset_20261030`.